**The `read:academy` scope**

`read:academy` is the scope that an Admin API key needs in order to call List Academy Enrollments, the beta Claude API endpoint at `GET /v1/organizations/academy/enrollments` that lists members' progress in Claude Academy courses. An Admin API key with this scope is the credential that the endpoint accepts. The endpoint serves Claude Enterprise organizations only, and it is unavailable to Claude Platform (Claude Console) organizations and to organizations with HIPAA readiness enabled.

```bash
# ANTHROPIC_API_KEY holds an Admin API key with the read:academy scope
curl https://api.anthropic.com/v1/organizations/academy/enrollments \
    -H 'anthropic-version: 2026-10-21' \
    -H "Authorization: Bearer $ANTHROPIC_API_KEY"
```